**Annotated listing: a project tag cost report in Python, piece by piece**

The listing breaks down November 2026 cost for a Claude Enterprise organization by claude.ai project and by the project tag `cost_code`. A project tag is a label on a project, made of a tag key and a value. The breakdown is a beta capability of the Usage and Cost Analytics API.

```python
client = anthropic.Anthropic()                                # A

rows = client.beta.organization.analytics.cost.list(          # B
    starting_at="2026-11-01T00:00:00Z",                       # C
    ending_at="2026-12-01T00:00:00Z",                         # C
    group_by=["claude_project_id",
              "tags.claude_project[cost_code]"],              # D
    limit=1000,
)

for row in rows:                                              # E
    tags = row.group.tags or {}                               # F
    cost_code = tags.get("claude_project", {}).get("cost_code")
    print(f"{row.group.claude_project_id}, {cost_code}: {row.cost.amount}")
```

**A.** No key appears in the code, because it is read from `ANTHROPIC_API_KEY`. It must be an Analytics API key scoped `read:analytics`, created by the primary owner after turning on the Analytics API. Keys belonging to a parent organization can't produce project tag reports.

**B.** The cost method receives four arguments: `starting_at`, `ending_at`, `group_by` and `limit`.

**C.** The two timestamps bound November. Reporting on another month means editing both.

**D.** In `tags.claude_project[...]`, the word `claude_project` never changes, and the brackets hold the tag key. To derive the key, take the tag's name from the tags page under **Organization settings** in claude.ai, lowercase it, and swap each space for an underscore: **Cost code** becomes `cost_code`.

**E.** Even with `limit=1000`, the loop visits every row, since the SDK fetches each page as needed.

**F.** The value lives at `group.tags.claude_project.cost_code`, and the project ID at `group.claude_project_id`. The `or {}` fallback and the chained `.get()` calls let rows with no tag value pass through, printing `None` for the code.